A doctoral student in neuroscience hears that the research app holding months of her analyses is being retired. She has two worries: that her work will vanish, and that it has not shown up when she signs in to Claude.

Anthropic addressed both when it announced on December 15, 2026 that Claude Science was moving from a standalone app into Claude. Work done in the Claude Science app won't be deleted when access to the app ends. It is saved on the computer or server where the app is installed, not in the user's Claude account, and for that reason Anthropic can't move it automatically. To bring it over, she goes to claude.ai/move-claude-science on the computer where she used the app. If she is on a Team or Enterprise plan, her admin may need to allow the move first.